Whether tickets reach your code through webhook events or through scheduled retrieval, a bare script that has Claude classify them is not yet ready to be integrated. The first delivery method is called push-based, because the ticketing system triggers your code. The second is called pull-based, because your code collects the newest tickets itself. Picking one over the other does not remove a step that they share: you need to wrap the Claude ticket routing script in a service.